**No redirects on metadata**

A redirect in front of a metadata document breaks the setup rules for workload authorization grants, the JWTs that a self-hosted Claude Managed Agents deployment signs in exchange for access tokens. Two parties are bound by this. The MCP server's owner publishes one document at the well-known address, plus any `resource_metadata` address named in the server's `401`, following RFC 9728. The authorization server's administrator publishes the other, and may choose between two formats: OpenID Connect metadata or RFC 8414.